The author of a plugin in an official Claude Code marketplace logs an event and marks a feature, then cannot find either under the names he passed in.

Claude Code's `telemetry` mod files an official plugin's rows under the plugin's own name. An event `<event>` is sent as a built-in's `<name>__<event>` would be. A feature `<feature>` is marked as `plugin_<name>__<feature>`. Each row also carries the plugin's id, in the form `<plugin>@<marketplace>`, as `pluginId`.

The mod derives `<name>` from the first half of that id. It is lowercased, its words of letters and digits are joined by one `_`, and it is cut at 48 characters. Where the id gives no such name, `unnamed` is used. If his plugin were called `Code-Helper`, for example, `<name>` would be `code_helper`, with two underscores separating it from the event.